Halfway through refactoring a billing module in Claude Code, Aisha realizes that she is signed in with her personal account. She switches to her work account in the same session, and the next reply takes noticeably longer and uses more tokens than the earlier ones.

Nothing is broken. Claude's reasoning is kept in encrypted thinking blocks. On Claude Mythos 5.2, Claude Fable 5.2, Claude Sonnet 5.5, and Claude Haiku 5.5, only the creating account or a linked account can read them, and the API drops thinking from an unlinked account without an error. Switching accounts in the middle of a Claude Code session has the same effect: the next response is slower and uses more tokens.

Aisha can keep working, because Claude Code handles thinking blocks for her. Signing in with the intended account before starting a session avoids the mid-session switch.